The nightly import behind a game studio's internal usage dashboard occasionally dies with a 503 while reading the Claude Code sessions that ran on artists' and programmers' laptops. The developer's code treats every failed response as fatal, so one bad call leaves the dashboard empty until morning.

One cause involves tags, the labels such as cost codes that users in eligible Claude Enterprise organizations can set on local Claude Code or Cowork sessions. The Compliance API's local session endpoints, under `/v1/compliance/apps/sessions/local`, return those labels in a `tags` object. When the API can't read the tags of a single session, the whole request returns a 503 error.

The correct handling is to retry the request with backoff, waiting longer between attempts. The import should wrap its list, retrieve, and messages calls in that retry logic instead of exiting on the first 503.